**Worked Example: Choosing Zoom App Types for Two Projects**

Suppose a team has two Zoom projects and follows the App Types reference in the partner-built Zoom plugin for Claude, published in Anthropic's knowledge-work-plugins repository.

**Project one: Zoom meetings inside the team's own app, with event notifications.** Zoom functionality is placed in another app through an embed, which is an SDK. A General App, the modular Zoom Marketplace app type, has three embeds: the Meeting SDK for Zoom meetings, the Contact Center SDK for Contact Center and the Phone SDK for Phone functionality. The reference's decision guide pairs each embedding need with a General App plus the matching SDK embed, so this project becomes a General App with the Meeting SDK embed. Had the team wanted Contact Center or Phone instead, the app type would stay the same and the embed would change to the Contact Center SDK or the Phone SDK.

The events are handled in the General App's Access tab. There the team configures Event Subscription for webhooks and the Secret Token, which verifies webhook notifications. The same tab holds WebSockets, for real-time event connections.

**Project two: a log of Zoom events and nothing else.** This service embeds nothing and never calls a Zoom API. A Webhook Only app fits it, because that type receives event notifications, makes no API calls and needs no OAuth tokens. Event logging is one of the two uses that the reference names as best for this type, and triggering external workflows is the other.